**Does a custom tool's output go back to Managed Agents as a plain string?**

*First integration. My function returns text, and I can't work out where to put it or how the session matches it to the call.*

Wrap it in a content block. In Claude Managed Agents (beta), the `user.custom_tool_result` event holds the output in `content`, a list of blocks. The match comes from `custom_tool_use_id`, which takes the ID of the `agent.custom_tool_use` event. That call event also supplies the tool's name and input. The Python payload, where `call_tool` is your own function:

```python
{
    "type": "user.custom_tool_result",
    "custom_tool_use_id": event.id,
    "content": [{"type": "text", "text": call_tool(event.name, event.input)}],
}
```

Other SDKs spell the ID parameter differently: `customToolUseId` in Java, `customToolUseID` in PHP, and `CustomToolUseID` in C# and Go.